After rewriting the system prompt for a Claude-powered travel itinerary planner, a developer sees quality grades hold steady while testers complain that some plans stop mid-sentence and others take ages to arrive. Her test script stores one number per case, so she can't confirm either complaint.

An eval (a set of inputs, a way to run the app on each, and a way to grade each output) can record more than quality. Its runner, usually a plain Python script, can log these side-channel metrics on every case:

- output length, in words or tokens
- tool-call count
- whether the model refused
- whether it hit `max_tokens`
- format adherence, when the output is structured
- cost
- latency

For the planner, the `max_tokens` flag shows which itineraries ran into the limit, and latency puts a number on the slow ones. Both sit beside the quality grade for the same case.